"Retrieval Augmented Generation with Claude" is a guide in Anthropic's claude-cookbooks repository on GitHub. Its files sit at the path `capabilities/retrieval_augmented_generation/`. The guide's subject is Retrieval Augmented Generation, abbreviated RAG, and it teaches readers how to use that technique to enhance Claude's capabilities with domain-specific knowledge. It is one of several guides in the repository's Capabilities directory, a collection in which each guide explores one particular capability of Claude in depth.